**Which response fields should an integration test check for cache hits?**

*Writing a Go test that sends the same cached system prompt to the Claude API twice. I'd rather assert on real numbers than on latency. What's exposed?*

Look at the `Usage` struct on the response from the Claude Go SDK. Two fields let you verify prompt caching: `resp.Usage.CacheCreationInputTokens`, for input tokens written to the cache, and `resp.Usage.CacheReadInputTokens`, for input tokens read from it. A hit shows up in the read count.

```go
resp, err := client.Messages.New(context.Background(), params)
if err != nil {
    log.Fatal(err)
}
fmt.Println("created:", resp.Usage.CacheCreationInputTokens)
fmt.Println("read:", resp.Usage.CacheReadInputTokens)
```

Capture both values for each of your two calls and assert on those.